The value `false` for `inference.gateway.streaming` addresses one gateway problem in self-hosted Claude Managed Agents: an `anthropic-messages` model gateway that rejects streaming. After an upgrade from 0.16.0 or earlier, model calls from the new release can fail against such a gateway. Make the change in the new release's files while the old release is still running, as with other upgrade preparation.